**Choosing how many built-in subagents to remove**

Claude Code has two different switches for built-in subagents. If the goal is to eliminate all built-in subagent types in non-interactive mode or the Agent SDK, use `CLAUDE_AGENT_SDK_DISABLE_BUILTIN_AGENTS`. If only Explore and Plan should go, leaving exploration to Claude's search tools or the general-purpose subagent, set the environment variable `CLAUDE_CODE_DISABLE_EXPLORE_PLAN_AGENTS` to `1`, which works from Claude Code v2.1.198 onward.

```json
{
  "env": {
    "CLAUDE_CODE_DISABLE_EXPLORE_PLAN_AGENTS": "1"
  }
}
```